**Q: Zoom labels endpoints Light, Medium or Heavy for throttling purposes. Which calls land where?**

The Zoom plugin's rate limiting guide, in Anthropic's knowledge-work-plugins repository, offers examples for three categories:

- **Light:** Get A Meeting, Get Meeting Recordings, Add Meeting Registrant and Update A Meeting.
- **Medium:** Create Meeting, List All Recordings, Get Past Meeting Participants and List Meetings.
- **Heavy:** Get Daily Usage Report and List Devices.

Related operations can fall into different categories. Updating a meeting is Light while creating one is Medium, and Get Meeting Recordings is Light while List All Recordings is Medium. The category determines which rate limit applies to the call, and these lists are examples rather than a full catalog.